**Pretty sure custom Skills on the Claude API belong to the session that uploaded them, like temp files. Right?**

No. A custom Skill, meaning a Skill bundle you upload yourself, belongs to the workspace it was uploaded to. It has no tie to a session, a conversation, or a particular end user. Every API key that has access to that workspace can read the Skill, use it in requests, and delete it.

When a Skill has to stay apart from other people's work, put it in a workspace created for that purpose. Then access that workspace only with API keys scoped to it.